Liran Benodis is the team lead for Data Security Posture Management (DSPM) at the cloud security company Wiz. In Anthropic's customer story, he said of the migration of the Python PDF library pypdf to Go: "This project would never have happened without Claude Code. The amount of effort and time that we would have needed to invest—we just wouldn't do it." Benodis also estimated that his team can now do 20 to 30 times the things it did before.